After logging in for admin rights, a developer building a recipe-planning service finds that the same login can no longer send a message to Claude. He had typed this into the `ant` CLI, Anthropic's command-line client for the Claude API:

```sh
ant auth login --scope "org:admin"
```

The `--scope` flag replaces the OAuth scopes (token permissions) that a login normally requests. His command asked for `org:admin` and nothing else, and that scope serves organization-administration endpoints; alone, it can't call Claude.

The additive form is `--admin`, available from `ant` 1.39.0, which puts `org:admin` alongside the scopes already being requested:

```sh
ant auth login --profile admin --admin --base-url https://api.anthropic.com
```

Scopes persist on a profile, the named stored login. If a profile already stores `org:admin` alone, `--admin` doesn't bring the other commands back there.